**Drawing a folder tree from an MCP server**

Oleg connects his TypeScript Agent SDK app to an MCP (Model Context Protocol) server that exposes engineering drawings in nested folders. He wants a file-browser view and has been treating any name without a dot as a folder.

The tool named `ReadMcpResourceDirTool`, whose output type is `ReadMcpResourceDirOutput`, lists a directory resource. It returns the direct children only, in a `resources` array whose entries have `uri`, `name` and an optional `mimeType`. Subdirectories are identified by the mimeType `"inode/directory"`, which replaces Oleg's guess. If the server couldn't list the directory, `error` holds a human-readable message that he can show as is.

```typescript
function draw(out: ReadMcpResourceDirOutput) {
  if (out.error) return console.error(out.error);
  for (const r of out.resources) {
    const kind = r.mimeType === "inode/directory" ? "dir " : "file";
    console.log(kind, r.name, r.uri);
  }
}
```